# Picking a trigger and a budget together

How often should a long Claude task check its token use? In the compaction-counter pattern for the Claude Messages API, the answer follows from two numbers that you set.

The pattern builds on threshold compaction, a beta (`compact-2026-01-12`) that summarizes older context at an input-token trigger on models such as `claude-opus-5-6`. A long conversation can be compacted many times, with the last `compaction` block representing the prompt's final state. Counting those events estimates cumulative usage on tool-heavy tasks, and `pause_after_compaction` hands control back to the client so that it can end the task gracefully. One edit carries both settings:

```python
{
    "type": "compact_20260112",
    "trigger": {"type": "input_tokens", "value": TRIGGER_THRESHOLD},
    "pause_after_compaction": True,
}
```

Start `n_compactions` at 0. Whenever `response.stop_reason == "compaction"`, run `n_compactions += 1`, append `response.content` as the assistant turn, and evaluate `n_compactions * TRIGGER_THRESHOLD >= TOTAL_TOKEN_BUDGET`. A true result is the cue to add a user message such as "Please wrap up your current work and summarize the final state."

| `TRIGGER_THRESHOLD` | `TOTAL_TOKEN_BUDGET` | First pause that passes the test |
| --- | --- | --- |
| `100_000` | `3_000_000` | 30th |
| `150_000` | `3_000_000` | 20th |
| `50_000` | `1_000_000` | 20th |
| `150_000` | `1_000_000` | 7th |

The first row holds the values from Anthropic's example, and the rest apply the same arithmetic.

- **For finer steps,** lower the trigger. The estimate moves in increments of one trigger value, and 50,000 tokens is the minimum allowed.
- **When the budget isn't a multiple of the trigger,** the estimate overshoots. In the last row it reads 1,050,000 when the test first passes.
- **To count every pause,** look for the `compaction` block, because a summary blocked by safeguards reports `refusal` as its stop reason.